**`onService:error:detail:` is deprecated on iOS**

`onService:error:detail:` is a deprecated name in the Zoom Contact Center iOS SDK. The Zoom plugin's Contact Center runbook, in Anthropic's knowledge-work-plugins repository, flags it among the deprecations to watch and points to its replacement, which carries an added `description:` part at the end:

```
onService:error:detail:               (deprecated)
onService:error:detail:description:   (use instead)
```